The tool version `computer_20251124` provides computer use on Claude Opus 5 when its beta header is sent. Its status on Claude Fable 5.2 and Claude Mythos 5.2 depends on the platform: Amazon Bedrock is the single exception, and everywhere else a request declaring it returns a 400 error. On those other platforms the successor is `computer_toolset_20260801`. Swapping the identifier is half of the work, since the agent loop must also be updated for the toolset.